A data analyst builds a quick agent to crunch spreadsheets of survey results and writes the shortest tool setup possible. It works, yet the agent never pauses before acting. The analyst wonders whether a required setting was skipped.

Nothing is missing. In Claude Managed Agents (beta), `default_config` on the agent toolset entry is optional, so this Python entry in `tools` is valid:

```python
{"type": "agent_toolset_20260401"}
```

When `default_config` is omitted, the agent toolset is enabled with the default permission policy, `always_allow`. A permission policy controls which tool calls can run, and `always_allow` means that calls run without a check. That accounts for the absence of pauses.

To get approval prompts, add `"default_config": {"permission_policy": {"type": "always_ask"}}` to the entry. On Amazon Bedrock the omitted case differs: the toolset gets `auto`, or `always_ask` where `auto` isn't available.